**How to set up a team with `oncall-init`**

`oncall-init` is the setup skill of claude-tag-oncall, a plugin for @Claude in Slack from Anthropic's claude-tag-plugins repository. These steps describe a run.

1. **Start in the right channel.** Use the team's public oncall / monitoring channel, the standing channel where its alerts land. Anyone can run the skill, and it is a one-time setup.
2. **Let Claude check and learn.** The skill verifies which tools Claude can reach and learns how the team runs oncall.
3. **Look at the proposed alerts, if any.** When a service has no alert rules, the skill proposes a starter alert set. Every threshold in that set is marked "(proposed)".
4. **Confirm the findings.** Claude shows what it found for you to confirm. It then saves the result as the team's section of the oncall memory, which is the shared set of notes that every channel reuses, and adds a short note for the channel you are in.
5. **Answer the closing offers.** At the close the skill offers scheduled routines. It also offers to mine the team's resolved incidents into playbooks with hit and miss counts. The mining is opt-in and sits behind a consent question.

**If the run is interrupted.** Each step of the skill ends at a check that is verified against the real artifact. An interrupted run therefore does not start over. It resumes at the first step whose check does not pass.

**When the setup needs changing.** Re-run `oncall-init` to update it.